**Finding out why a federated token exchange was denied**

A developer whose Kubernetes pod cannot swap its service account token for a Claude API access token will not learn the cause from the error itself. Under Workload Identity Federation, the failure comes back as an opaque response: status `401`, type `authentication_error`, message `Authentication failed`. To see the actual deny reason, open `platform.claude.com/keys/workload-identity?tab=history`, which is the Claude Console's authentication history page.